**Which key and scope for denying connector requests via the Claude API?**

Use an Admin API key that carries the `write:connector_requests` scope. That is the accepted credential for Deny Connector Request, `POST /v1/organizations/connector_requests/{directory_connector_id}/deny`, which turns down the members waiting on one directory connector. With curl, the key goes in the authorization header:

```bash
-H "Authorization: Bearer $ANTHROPIC_API_KEY"
```

A correct key is not enough alone. The Connectors API is in beta, so each request also needs `anthropic-beta: ce-connectors-2026-09-16`, and a request without that header gets `404`. The organization must be a Claude Enterprise one: Claude Platform (Claude Console) organizations and organizations with HIPAA readiness enabled don't have access.